The finished program of Anthropic's Python async tool loop tutorial (Claude Messages API, model `claude-opus-5-6`) prints the `text` blocks of each response:

```python
for block in response.content:
    if block.type == "text":
        print(block.text)
```

Typically `claude-opus-5-6` calls the slow `run_tests` tool, waits for its result, and reports the failed test. The waiting takes one of two forms, a call to the `wait` tool or an ended turn, and a remark that the tests are running may come first. The loop copes with either form. Since `run_tests` is a stand-in that sleeps for 10 seconds, the report appears after a pause.